Kwame's help-desk server, built on the Model Context Protocol (MCP), asks users to pick one priority from this field:

```json
{ "type": "string", "enum": ["p1", "p2"] }
```

Users can't tell what the codes mean. His first idea is to leave the list in place and attach a second list of labels beside it.

That idea reproduces the non-standard `enumNames` approach, which MCP proposal SEP-1330 (created 2025-08-11) marked as legacy. Under the proposal, the standards-compliant way to add display titles to a single-select enum is to replace the `enum` array with a `oneOf` array of objects. Each object has `const` for the value and `title` for the display name:

```json
{
  "type": "string",
  "oneOf": [
    { "const": "p1", "title": "Urgent" },
    { "const": "p2", "title": "Normal" }
  ]
}
```

The current MCP specification and its changelog override SEP-1330, which is preserved as a historical record.